Airbnb Search & Listings is a Desktop Extension listed among the plugins in the Claude marketplace on claude.com. According to its listing, it does two jobs: it searches Airbnb listings with advanced filtering, and it retrieves detailed information about a property. The marketplace page sums this up in one line, "Search Airbnb listings with advanced filtering and get detailed property information", and offers an "Add to Claude" link.